**"Demo" in the claude-code-playground entry template**

"Demo" is a section of the entry README template in anthropics/claude-code-playground, a GitHub repository of Claude Code setups, skills and demos from Anthropic DevRel. It asks the author for a screenshot, a GIF or a short video, or a link to one of these. The template adds a size rule: "Keep binary assets small; link out for anything large."